WebSocket connection failures in the voice assistant of the ElevenLabs <> Claude cookbook (anthropics/claude-cookbooks) show up as connection errors, timeouts or stream interruptions. The cookbook gives four checks in order: confirm the internet connection is stable, verify the firewall isn't blocking WebSocket connections on port 443, try disabling a VPN or proxy temporarily, and make sure API rate limits aren't being exceeded, with usage visible in the ElevenLabs dashboard. If trouble continues, it directs developers to ElevenLabs Status at status.elevenlabs.io for service updates.